**From old architecture to unmet mandates: a causal chain in Anthropic's Code Modernization Playbook**

Anthropic's Code Modernization Playbook traces blocked digital transformation to a single root cause, which it calls legacy engineering practices. Its argument can be laid out as a sequence.

1. **Old decisions persist.** Across industries, architectural choices that are decades old go on constraining transformation initiatives.
2. **Knowledge leaves.** As staff turn over and organizations change, documentation is often lost. The original designers and implementers have often departed too, along with the context that made the systems comprehensible.
3. **Logic becomes trapped.** Critical business rules survive in code that few can understand, and the number who can safely modify it is smaller still.
4. **Rules move while systems stand still.** Compliance requirements continue to evolve, but legacy systems remain static. The distance between what regulations demand and what the systems can deliver keeps widening.
5. **Industries feel the debt.** The playbook gives three results of technical debt. Financial services organizations running batch-processing systems struggle to add real-time fraud detection. Healthcare providers with siloed databases cannot meet interoperability mandates. Retailers confront customer data protection requirements that their legacy architectures were never designed to support.

The playbook describes organizations in this position as trapped between the fear of change and the escalating risk of keeping things as they are, amid increasing cyber threats and regulatory scrutiny.